"Daily limit reached" is what a custom widget in Claude for iOS (beta on Pro, Max, and Ultra) can say after it has asked Claude 30 times in a day on a device; the count is per widget and per device. The plan's usage limits also apply. Making or changing a widget counts toward them, as does each answer a widget gets from Claude and the safety checks Claude can run on a widget's actions.